Mitratech Legal is a Claude marketplace plugin for Mitratech TeamConnect, and most of its tools only read data. For the tools that write, the plugin's listing describes an approval step: Claude asks for the user's approval before running any tool that creates, changes or deletes a record in TeamConnect.